A drone-inspection report writer gets Claude through Claude Models on Google Cloud (Anthropic managed), while its sister product runs on Claude Platform on AWS. Neither admin can find the place to sign Anthropic's agreement for no-retention service.

Both are looking for the Verification Portal, where the **Platform Zero Data Retention terms** are accepted under **Programs**. On these two platforms the route runs through the Claude Console:

- **Claude Platform on AWS:** sign in to the Claude Console from AWS with the **Admin** role.
- **Claude Models on Google Cloud (Anthropic managed):** open the Claude Console from Google Cloud.

From there the step is the same. On the Grants or Programs page at https://platform.claude.com/settings/grants, click **Open Verification Portal**.

Timing matters, since accepting too early can give zero data retention (ZDR) to ineligible customers. When several organizations offer ZDR, traffic is separated in all of them first.